Family-history books are the product of a genealogy startup, which feeds Claude a large bundle of parish records and caches it. The developer expected one cache write per book, but long books often show a second write right after a pause.

The startup combines prompt caching with Resumable Messages, the beta Claude Platform feature that resumes a paused turn. Under this combination, complete content blocks up to a cache breakpoint count as cache writes or cache reads. The unfinished block counts toward `input_tokens`.

Timing explains the second write. A 5-minute cache can expire while a long response is being produced, and the resuming request then writes the prompt to the cache again. When pricing a long book, the developer should allow for a resuming request being billed a cache write where a cache read was hoped for.